A developer at a school district wants to adapt Anthropic's teacher tools and needs to find where the rules for writing quick math quizzes are kept. She has cloned the GitHub repository anthropics/k12-teacher-skills, which holds the agent skills included with Claude for Teachers.

The file she needs is `plugin/skills/k12-check-for-understanding/references/math.md`. It is the full instruction set for the build, Step 4 of the skill's SKILL.md, in which Claude writes a formative check of 1–3 items for a math standard. The file has four numbered parts: determining the aspect of rigor, mapping documented errors to stem features, designing items, and writing teacher-facing notes. It points to three neighboring files: `references/learning-commons-kg.md` for the prioritized errors, `references/output.md` for markup and templates, and `references/verification.md` for checking the written files.